**New to EFS here, and we're on Claude Platform on AWS. Which data are we expected to host, and whose access rules apply to it once it's there?**

You host all three categories, and your rules apply. With Enterprise Frontier Safeguards (EFS, in beta) on Claude Platform on AWS, you bring the storage for:

- **Sealed Safety Data:** prompts, responses, and model reasoning, encrypted in Anthropic's format.
- **Transcripts:** readable copies of a prompt and response for your team.
- **Safety Correspondence:** Safety Cases, Safety Notices, and your Safety Case Responses, which never include prompts or responses.

The stored data falls under your own access policies and your own audit logging.